`tokio::spawn` is where slow custom tools and slow approvals belong in a Rust client for Claude Managed Agents (beta). A custom tool is one that the application runs itself, and an approval is its allow or deny decision on a paused call. Moving that work into a spawned task lets the event loop go on reading the session's server-sent events (SSE) stream in the meantime.

```rust
while let Some(event) = stream.try_next().await? {
    match event {
        Event::AgentCustomToolUse(call) => {
            tokio::spawn(async move { /* slow work for `call` */ });
        }
        _ => {}
    }
}
```

`Event` is an alias for `BetaManagedAgentsStreamSessionEvents`. Permission checks are omitted from this sketch.